An organization that keeps its MCP servers inside a private network, and wants Claude to reach them without opening inbound firewall ports, can do this on Claude Enterprise. Anthropic describes in the Claude changelog a way to make that connection without opening the firewall to inbound traffic. The feature is named MCP tunnels, and Anthropic made it generally available for Enterprise accounts.